A library's catalogue tool must receive either an ISBN or a title. Tomás, who builds it in TypeScript, marks both optional and rejects bad calls by hand, because the older Model Context Protocol (MCP) rules allowed only `type`, `properties` and `required` in `inputSchema`, the schema for a tool's arguments.

The TypeScript SDK reference implementation of MCP proposal SEP-2106 (created 2026-01-06) removes that limit. There `inputSchema` keeps `type: "object"`, since arguments are objects, but accepts any further JSON Schema properties, including compositions such as `oneOf` and `anyOf`:

```json
{
  "type": "object",
  "properties": {
    "isbn": { "type": "string" },
    "title": { "type": "string" }
  },
  "oneOf": [{ "required": ["isbn"] }, { "required": ["title"] }]
}
```

One caution applies: clients written before SEP-2106 may fail to validate an `inputSchema` with keywords beyond the original three.